**Q: My understanding is that a markdown file placed in the assets folder of Anthropic's clinical trial protocol skill gets picked up as a template without any configuration. Correct?**

Yes. The clinical-trial-protocol-skill in the anthropics/life-sciences repository, which generates clinical trial protocols for medical devices or drugs, treats any `.md` file in its `assets/` directory as a clinical protocol template. Such a template is a reference for how a protocol is structured and offers guidance on its content. According to the skill's SKILL.md, the system automatically detects the available templates and uses them dynamically. What qualifies a file as a template is its `.md` extension and its location in `assets/`.